"ended on an API error and scored 0 without grading" is a warning that Claude Code's `claude plugin eval` writes to stderr. It means the API answered the last request of at least one eval run with an HTTP error, for example a rate limit or a plan usage limit. Such a run scores 0 and has no grader results. The command then exits non-zero, whatever the case scores are and whatever `--threshold` is set to. Before Claude Code v2.1.299, these runs were graded on what they had produced.